**Just raised `max_tokens` way up for our Claude API agent. Does anything else about the request need to change?**

Yes: stream the response. Agentic requests on the Claude API are meant to carry a generous cap, 64,000 tokens unless the target model's section of the Effort parameter documentation recommends a different value. The cap can go as high as the model's maximum output when losing a single attempt to truncation would be costly. Responses that large should be streamed. If your code currently waits for the complete reply in one piece, switch it to streaming in the same change that raises the cap. Keep checking for `stop_reason: "max_tokens"` too, since it marks an attempt that was still cut off.